**Code review: a follow-up turn in a C# code review bot**

The pull request extends a bot built on the Claude C# SDK. Its first request to `claude-opus-5-6` used `System = "You are a code reviewer."`, the history lives in a `List<MessageParam>` named `messages`, and the first response is stored in `first`. The author wants type annotations from the second turn onward and submitted this:

```csharp
messages.Add(new AssistantMessageParam { Content = first.Content.Select(b => new ContentBlockParam(b.Json)).ToList() });
messages.Add(new SystemMessageParam { Content = "From now on, include type annotations." });
messages.Add(new UserMessageParam { Content = "Now review the calling code." });
```

*Line 1, approved.* Mapping every response block to `new ContentBlockParam(b.Json)` and collecting them with `ToList()` records the reply as the assistant turn.

*Lines 2 and 3, change requested.* `SystemMessageParam` is the right type for an instruction added mid-conversation, but its position is wrong. Here it comes after an assistant turn and before a user message. It has to come immediately after a user message, and only an assistant turn or the end of the list may follow it. Swapping the lines fixes both problems:

```csharp
messages.Add(new UserMessageParam { Content = "Now review the calling code." });
messages.Add(new SystemMessageParam { Content = "From now on, include type annotations." });

var second = await client.Messages.Create(new MessageCreateParams
{
    Model = "claude-opus-5-6", MaxTokens = 1024, System = "You are a code reviewer.", Messages = messages,
});
```

*On the second request.* Please pass the original `System` string again, as shown, and do not append the annotation rule to it. With this feature the new instruction travels in `Messages` while `System` stays untouched.